**Creating files and running code in a HIPAA-ready Claude Enterprise organization**

Having Claude create files or execute code is within Anthropic's Business Associate Agreement (BAA) for a Claude Enterprise organization that activated HIPAA compliance and accepted a BAA version after 12/2/25. Any use of external websites, and any network access, lies outside that coverage. The Eligible Service carrying this exception is the feature called File creation & code execution.